**`--tool`, `--event`, `--message`: append among themselves, replace against stdin**

`--tool`, `--event` and `--message` build arrays in an `ant` CLI request to the Claude API, one element per occurrence. Appending happens only between flags. Against a stdin body, even a single flag replaces the matching array entirely. In this beta agents command, `search_docs` becomes the only tool, whatever `tools:` list `agent.yaml` contains:

```sh
ant beta:agents create \
  --tool '{type: custom, name: search_docs, description: Search the docs, input_schema: {type: object, properties: {query: {type: string}}}}' \
  < agent.yaml
```